**Q: I'm not very comfortable in a terminal. Does the "Agents that remember" workshop have a point-and-click route, and which agent would I pick?**

It does have one. The Code with Claude 2026 workshop "Agents that remember" gives its exercise steps in two forms, one via the preview `ant` CLI and one via the Console at https://platform.claude.com/. You still need a terminal, because setup runs `./scripts/bootstrap.sh` there, and the workshop asks you to keep the Console open alongside the terminal since you will use both throughout. When you create a session in the Console, choose the agent and environment that the bootstrap script created: the agent is named `cwc-agent` and the environment is named `cwc-env`.